Cowork cloud sessions got two permission changes in Claude Code 2.1.299, one for auto mode and one for sessions outside it. In auto mode, a `PermissionRequest` hook can no longer approve shell commands or subagents, and those prompts either wait or are denied. Outside auto mode, the change concerns Claude in Chrome: when the safety classifier flags an action on an approved site, the user is now asked instead of the action being refused, unless managed settings apply.